A sales manager at a company on Claude Enterprise saw a former colleague, who had a personal paid plan, producing documents and slide decks inside a Claude conversation in September 2026. Her own work account offered nothing like it, and she asked why.

Anthropic launched Claude Docs and Claude Slides on September 16, 2026. Docs is for writing a document together with Claude, and Slides has Claude draft a presentation. The same day, Claude Design, which Anthropic built for visual work, began working inside conversations. At launch all three were in beta on paid plans, and Enterprise admins chose when to turn them on. That condition explains the gap: in her organization the timing was the admin's decision, so the admin was the person to ask about getting Docs, Slides, and Design.